# One parameter, two homes: `inference_geo` across Claude APIs

The `inference_geo` parameter selects the geography that serves model requests. Both the Messages API and Claude Managed Agents have it, but they place it differently.

On the Messages API, `inference_geo` is a top-level request parameter. Managed Agents is organized around agents, which are persisted, versioned configurations, and sessions, which are stateful interactions with an agent. There the parameter always sits inside the `model` object, and the top level is never the right place for it. Code ported from the Messages API therefore has to move it:

```json
{
  "name": "Release notes writer",
  "model": {"id": "claude-opus-5-6", "inference_geo": "us"}
}
```

Two values are accepted, `"us"` and `"global"`. Setting the field on a model without support for geographic inference pinning returns a 400.

A value set this way is called a pin, and it holds for as long as the session lives. No mid-session change is possible. An agent without a pin behaves differently: every model request uses whatever the workspace's default inference geo is at the moment that request is served. One unpinned session can thus have early and late requests served under different defaults if the workspace default changes in between.

Session creation is the one point at which a session can depart from its agent's geography. A `model` override supplied then can give that session another pin or remove the pin, and it affects that session only. A pin chosen by override still has to pass validation against the workspace's `allowed_inference_geos`, the list of geographies that the workspace permits.